**Q: Would ib-check-deck question a market-leader claim just from the arithmetic, even if the claim and the figures are worded consistently?**

Yes, a plausibility check is part of its data-narrative alignment step. The `ib-check-deck` skill, which belongs to the Pitch Agent plugin in Anthropic's anthropics/financial-services repository, illustrates this with a hypothetical case. A deck calls a company "#1 in a $100B market" while showing $200M in revenue. Dividing $200M by $100B gives a 0.2% share, and the skill's verdict is that this is not #1. Claude is therefore expected to test a market position claim against the revenue and market size shown, instead of accepting the headline as written.